A legislative staffer is preparing a briefing on AI in government security work. He has Anthropic's view and now wants to hear how the cloud provider describes what agencies have been asking for.

Alex Martinez, Director of Global Government Solutions Architecture at AWS, gave that view in Anthropic's November 30, 2026 announcement: "Government security teams have told us they want frontier AI for cyber defense without giving up the controls their missions require. With Claude Mythos 5.2 in AWS GovCloud (US), verified defenders can find and fix vulnerabilities faster, on infrastructure built for ITAR workloads and operated by U.S. citizens."

The staffer should attribute both the account of agencies' wishes and the description of the infrastructure to Martinez. "Verified defenders" are organizations verified through Anthropic's Cyber Verification Program.